The `/chronology` skill in the litigation-legal plugin of Anthropic's anthropics/claude-for-legal repository handles repeat runs by versioning. If a prior chronology exists for the matter, the version number increments and the user is shown a diff summary of the changes. Before finalizing, the skill asks the user to check the entries marked 🔴, the top tag in its 🔴/🟡/⚪ significance scale, with the prompt: "Here's what I built. Scan the 🔴 entries — anything I miscalled?"